"Am I actually in our Claude organization?" is a question that help desk technician Lucía gets several times a week. Her current answer involves downloading every member, page by page, and searching the output for the person's address.

The Claude API's List Users endpoint, `GET /v1/organizations/users`, can do the lookup itself. Its optional `email` query parameter, a string in email format, filters the members by email address:

```bash
curl -G https://api.anthropic.com/v1/organizations/users \
    --data-urlencode 'email=user@example.com' \
    -H 'anthropic-version: 2026-10-21' \
    -H "Authorization: Bearer $ANTHROPIC_API_KEY"
```

The response keeps the usual list shape, so Lucía reads the `data` array. A member found there shows an `id`, `name`, `role` and `added_at`, which lets her tell the employee their role and the date they joined.